**First week on the job. We have accounts on Google-managed Claude and on Foundry hosted by Anthropic, and I was told to "turn down effort." Where does that work?**

Effort is a parameter that lowers or raises how many tokens Claude spends answering. On Claude Models on Google Cloud (Google managed) and on Microsoft Foundry (hosted on Anthropic), it is listed for the Messages API only, where you set `output_config.effort` on the request. Neither lists it for Managed Agents.

Both share one list of eighteen models:

- Claude Fable 5.2, 5.1 and 5
- Claude Mythos 5.2, 5.1 and 5
- Claude Opus 5.6, 5.5, 5, 4.8, 4.7, 4.6 and 4.5
- Claude Sonnet 5.6, 5.5, 5 and 4.6
- Claude Haiku 5.5